# Decision Guide: Handling Handoff Situations in a Legal Clinic

Professors and departing students both use `/semester-handoff`, the skill in Anthropic's legal-clinic plugin (anthropics/claude-for-legal) that writes memos passing clinic cases to new students. The questions below show how it treats common situations.

**Is the whole cohort leaving, or one student?** For the full cohort, the professor runs the skill to orchestrate offboarding. A student transitioning mid-semester, for instance on graduation or withdrawal, can run it on their own cases.

**Does the clinic lack a central list of active cases?** The first workflow step pulls cases from intake records, the case_ids in `deadlines.yaml` and the client-comms folders. Without a central list, the instruction to Claude is: "Ask for it. Don't guess."

**Has no successor been chosen?** The mapping from outgoing to incoming owner shows "TBD — professor to assign".

**Where does an unresolved matter go?** It belongs under "What's open", which takes pending decisions, research gaps and open communications. A client who hasn't decided on a settlement offer is one example, and an awaited reply from opposing counsel's office is another.

**Where does knowledge about the client go?** "Client relationship" holds the frequency and means of contact, language preference, trust-building notes, circumstances that affect scheduling, and planned contact or appointments.

**Does the professor have a caution to pass on?** It goes in "Professor's flags for incoming student", which is filled through professor review before the memo reaches the new student.

**What should the new student do at once?** "First-week priorities" lists a specific action, a deadline-driven task and a knowledge gap to close.